Test questions for a Claude-powered genealogy research assistant came from a spreadsheet with many columns: difficulty, record language, the original row number and volunteers' long comments. The developer turned every column into a visible label, and the report became cluttered.

A `results.jsonl` row in the `/claude-api build-eval` layout has two homes for this information. The deciding question is whether someone needs it to make sense of the case's score. Short labels of that kind, such as difficulty, source, user segment or language, go in `tags`. The first tag groups the table and the others display as chips beside the prompt. Provenance IDs and raw annotator notes go in `meta`, which is carried through but never rendered.

```json
{"tags": ["census", "hard", "german"],
 "meta": {"sheet_row": 212, "note": "surname spelled two ways"}}
```